A print-on-demand shop's agent submits orders to a supplier whose older API wants the secret key inside the posted payload. The developer stored the key as an environment variable credential in a vault and now needs to control which part of the outgoing call receives the real value.

Claude Managed Agents vaults gained a setting for this on June 30, 2026: `injection_location`, on environment variable credentials. It controlled where the credential's value was substituted at egress, the point at which the agent's request goes out. There were three placements: the outbound request's headers, the request body, or both.

For this supplier, the developer sets `injection_location` so that substitution happens in the request body. A second supplier that reads its key from a header would use header placement, and one that checks the two places would use both.